`name`, `display_name`, `description`, and `manifest_version` on a plugin created with `POST /v1/organizations/plugins` in the Claude Enterprise Plugins API are taken from the uploaded files. The response also includes `content_scan`, the result of scanning the served version. When content scanning is on, `content_scan.status` is `processing` in that response, and the verdict arrives asynchronously:

```json
"content_scan": { "status": "processing", "assessment": null, "reason": null }
```